**Opus 5.6, effort, regular Messages calls. Which clouds?**

Five cloud offerings list effort for Claude Opus 5.6 through the Messages API:

- Amazon Bedrock (bedrock-runtime)
- Claude Platform on AWS
- Claude Models on Google Cloud (Anthropic managed)
- Claude Models on Google Cloud (Google managed)
- Microsoft Foundry (hosted on Anthropic)

Two do not: the Messages API on Amazon Bedrock, and Microsoft Foundry (hosted on Azure). Watch the names, because Amazon Bedrock and Amazon Bedrock (bedrock-runtime) are separate entries with different model lists. On Amazon Bedrock, Claude Opus 5.6 is listed for effort only through Managed Agents.

Effort, set as `output_config.effort` on a Messages API request, controls how many tokens Claude spends on its response.